**Q: I was in a hurry and moved my Claude Design project without a few files, figuring I'd bring them over next week. How do I do that?**

Files left behind in a move from standalone Claude Design to Claude can't be moved later. They stay in the read-only copy in the standalone version and are deleted some time after it closes.

You can still get them. They're included when you download the project as a .zip file, so download it from the standalone version (claude.ai/design) before the site closes on December 14, 2026. To see exactly which files were skipped, open the moved project in Claude, find its "Move report," and look under "Left out."